A self-hosted sandbox can't supply a Claude Managed Agents (beta) agent with skills stored in GitHub, since this kind of sandbox lacks support for GitHub repository resources. Repository skill discovery, the session-start scan of `.claude/skills` in a mounted repository, runs in cloud sandboxes. A session that needs skills loaded this way has to use a cloud sandbox.